# How to prepare an incident procedure for Cyber Verification Program Specialized Access

Customers with Specialized Access in Anthropic's Cyber Verification Program have to keep a documented procedure for the case where the grant may have been compromised or misused. These steps follow the Incident Procedure requirement for that access level.

1. **Check whether the requirement is already satisfied.** For a government entity, a FISMA Authority to Operate satisfies it, provided that the authorization comes with an annual independent Inspector General assessment against NIST SP 800-53. A government entity without a FISMA authorization can rely on an equivalent national scheme, which satisfies the Incident Procedure, Background Checks, and Managed Devices and Malware Protection requirements. Customers who qualify under neither route continue with step 2.

2. **Set the scope in writing.** State that the procedure covers suspected compromise of the grant and suspected misuse of it.

3. **Describe credential revocation.** Specialized Access separately requires the ability to revoke any compromised credential or identity within 24 hours, so write steps that fit inside that limit.

4. **Describe seat suspension.** Explain how the seat of an Approved User, a person permitted to use the Granted Workspace, is suspended.

5. **Describe how Anthropic is notified.** At every access level, suspected breaches or misuse involving the grant must be reported within 72 hours, and a security incident within 24 hours. The customer's Account team contact is one place to report.

6. **Maintain the document.** The obligation is ongoing, and Anthropic may request evidence of compliance with the program's security requirements.

Steps 3 to 5 match the three required subjects. A procedure that handles revocation and suspension but omits notifying Anthropic is incomplete for Specialized Access.